A process that has both `ANTHROPIC_API_KEY` and `ANTHROPIC_AUTH_TOKEN` set, and passes no credential in code, authenticates to the Claude API with the key. It also gets a single warning, which C# v13 writes to stderr, Java v3's `fromEnv()` writes to `System.err`, and Go v2 logs. The key is chosen because these SDKs stop at the first match, checking the API key variable, then the token variable, then `ANTHROPIC_PROFILE`, then the workload identity federation variables, and last the active on-disk profile. That sequence is the credential precedence order.